**Let members add plugin marketplaces and Let members add their own plugins**

"Let members add plugin marketplaces" and "Let members add their own plugins" are Claude for Government settings added in release 2026.09.10.1. They are under Config > Integrations at the tenant, organization, and group levels, and both are off by default. Unless an admin turns them on, members on Claude Desktop 1.37937.0 or later cannot add plugin marketplaces or plugins of their own. Marketplaces and plugins that members had already added keep working.